Where can a satellite launch calendar run if it relies on Claude Mythos Preview and needs fresh schedule information from the internet? The developer assumes that any platform with online lookups will do.

For this model the list is specific. The web search tool, which gives Claude real-time web content and returns citations, is supported for Claude Mythos Preview (`claude-mythos-preview`) on three platforms: the Claude API, Claude Models on Google Cloud (Google managed), and Microsoft Foundry. The tool in general is also stable on Claude Platform on AWS and Claude Models on Google Cloud (Anthropic managed), but those two are not named for Mythos Preview. If the calendar goes to the Google managed offering, it uses the basic version, `web_search_20250305`, because dynamic filtering of results is not offered there.